Claude in Microsoft Foundry supports most Claude features, with a defined set of exceptions. The unsupported features include the Admin API, the advisor tool, Claude Managed Agents, the Compliance API, the Models API and the Message Batches API. These gaps apply to Foundry as a whole, whether a deployment is hosted on Azure or hosted on Anthropic.